A reader who may want to check a number immediately is one reason Claude attaches a link directly to the claim, as `[descriptive claim text](source_url)`, in an asset-comps analysis. Inline markdown links are likewise the preferred form for trial results and endpoints, for regulatory approvals and their dates, and for competitive claims about a therapy's stage, timing or efficacy. This preference over numbered reference lists is stated in `asset-comps/references/04-writing-style.md`, the writing style guide in Anthropic's anthropics/life-sciences repository.